Someone facing a Zoom OAuth error code in the range 4700-4741 can find it in troubleshooting/common-errors.md, while a person who wants preflight checks before deep debugging has a 5-minute runbook, RUNBOOK.md. Token expiration, refresh and revocation have their own concept page, as does the choice among OAuth flows. Production examples show Redis caching, MySQL storage and auto-refresh. These files are the quick navigation targets of the `zoom-oauth` skill in the Zoom plugin for Claude.